# The `hello` profile in the OpenShell policy example

Anthropic's claude-quickstarts repository contains an example, in `managed-agents/self-hosted-sandboxes/openshell-policy/`, about limiting the network access of Claude Managed Agents sessions whose tools run in NVIDIA OpenShell sandboxes. A sibling example, `../openshell/`, gives every session the same `policy.yaml`. The policy example's README says this "stops being enough with a second kind of agent", because someone has to decide what each kind may reach.

One profile in the example is named `hello`. Its task file, `policy/profiles/hello/task.md`, is two sentences long:

```
Agents on this profile fetch public web pages and summarize them. They should
need read access to the sites a task names, through curl, and nothing else.
```

The first sentence gives the job, which is retrieving pages from the public web and producing summaries of them. The second states the expected need and narrows it in three ways. The access is for reading. It applies to the sites that a task names. It goes through curl. The closing words, "and nothing else", say that these agents should need no access beyond that.

The wording is "should need", so the file describes what `hello` agents are expected to require. The upper limit on network access is expressed in a different kind of file, which the example calls a ceiling and OpenShell calls a boundary policy. There is one ceiling per kind of agent, and it states the most network access that any session of that kind may ever hold. A person writes the ceiling and signs it, and nothing in the example accepts one that is unsigned or has changed since it was signed.